**What's the full enum for `source.application` in Inference hooks?**

There is no closed enum; the field is an open string that names the Claude product behind a request. In Inference hooks frames, which Claude Enterprise organizations receive at their AI security server, common values are `claude-ai`, `claude-code`, and `cowork`. You will also see `config-test`, used by connection tests and by the circuit breaker's automatic recovery checks.

```json
"source": {
  "application": "claude-ai",
  "client": "web"
}
```

New values may show up later. Parse the field as a plain string, because your server must not reject a request on the grounds that it doesn't recognize the application. The neighboring `client` field answers a different question, namely what kind of app the product is used in.